`cache_control` can be placed, relocated or deleted anywhere in a Claude API request with no effect on preserved thinking. When a `thinking` block is sent back, the API runs a prefix check to confirm that the conversation before the block is unchanged, and cache markers do not count in that comparison. A marker that sat on an early block in one request and is gone or elsewhere in the next does not invalidate any replayed thinking.